**How long from sign-up to badge?**

Noor leads enablement at a software company and wants the typical number of days between an employee joining a Claude Academy course and earning its badge. So far she has asked people to send screenshots.

The List Academy Enrollments endpoint of the Claude API (`GET /v1/organizations/academy/enrollments`) supplies both dates on each `BetaAcademyEnrollment`, as RFC 3339 timestamps. `created_at` records when the member first enrolled. `badge_issued_at` records when the member's badge for that course was issued:

```json
{
  "created_at": "2026-12-03T16:20:00Z",
  "badge_issued_at": "2026-12-08T18:04:10Z"
}
```

Here the gap is about five days. While a member has no badge, `badge_issued_at` is null, so Noor skips those records before subtracting.

Her company can use the endpoint as a Claude Enterprise organization. Claude Platform (Claude Console) organizations and organizations with HIPAA readiness enabled are not eligible.